A telecom's platform team runs network-troubleshooting agents on self-hosted Claude Managed Agents in Kubernetes. Investigations that span many days end once their event history gets large, and an engineer wants more headroom.

The ceiling is the event read limit, the most bytes of one thread's events that the server reads into memory. By default it depends on the container's memory limit, so the fix belongs in the server Helm chart's memory values:

1. Increase `server.resources.limits.memory` above its default of 6 GiB. For example, 10 GiB gives a read limit of 2 GiB.
2. If the team has set `server.goMemLimit`, increase that as well.
3. Apply the change: run `helm upgrade` from the installed release's archive with every values file and `--set` value in use, restart the servers, and check the rollout status.